The Claude Security Plugin's GitHub Action, `anthropics/claude-plugins-official/plugins/claude-security`, scans code for security vulnerabilities and can authenticate by methods other than a Claude API key. Each method changes a few lines of the workflow files, and the action's other inputs stay as they are. Amazon Bedrock serves as an example: the workflow gains `id-token: write`, gains an AWS credentials step, and swaps the API key input for `use_bedrock: "true"`.

```diff
 permissions:
   contents: read
+  id-token: write

       - uses: actions/checkout@v5
         # ...

+      - uses: aws-actions/configure-aws-credentials@v4
+        # ...

       - uses: anthropics/claude-plugins-official/plugins/claude-security
         with:
-          anthropic_api_key: ${{ secrets.ANTHROPIC_API_KEY }}
+          use_bedrock: "true"
+          # ...
```